A cache at a translation agency keeps only the newest copy of its Claude security results. A Python job decides which copy wins with `a["evaluated_at"] > b["evaluated_at"]`, and a test with two times in the same second picks the older one.

Times in a Security posture response from the Claude Compliance API are RFC 3339 UTC strings with either six fractional digits or none. As text, `2027-02-09T09:00:02.417305Z` sorts before `2027-02-09T09:00:02Z` because "." precedes "Z", although it is the later moment. Parsing first gives the right order:

```python
from datetime import datetime

def parse(value):
    return datetime.fromisoformat(value.replace("Z", "+00:00"))

newer = parse(a["evaluated_at"]) > parse(b["evaluated_at"])
```

The same treatment applies to `attested_at` in an attestation. A fixed format pattern that demands fractional digits would fail on values that have none.